**Keeping an async call in `messages` (Claude Messages API)**

The `messages` array holds the state of an async tool call, a call answered first with `status: "running"` and later with more results. The API reads that state only from the conversation. While the call is running, keep the call and all its results. After it has ended, keep the call and its first result for as long as `messages` contain a later result of that call.